Kenji maintains an agent that compiles a daily digest for a trade newsletter. The office closes for two weeks in August, the editor sometimes wants a fresh digest at midday, and the newsletter may be retired next year. He wonders whether a fixed timetable will box him in.

His digest runs as a scheduled deployment in Claude Managed Agents, meaning that a new agent session starts on a cron schedule. Anthropic announced the feature in public beta on June 9, 2026, with controls for each of his cases. A deployment can be paused, resumed, or archived at any time, and extra runs can be triggered on demand.

For the August break, Kenji pauses the deployment and resumes it when the office reopens. When the editor asks at midday, he triggers an extra run. If the newsletter ends, he archives the deployment.